Approval prompts are piling up for Sunita, who manages a property rental office. She wants the system to decide routine calls itself, but she insists on personally seeing any change to a tenant's rent first.

Claude Managed Agents offers the `auto` permission policy:

```json
{"type":"auto"}
```

Under it, the server evaluates each call, looking at the tool, its input and the session so far. It then does one of three things. It runs the call. It denies the call, in which case the agent gets an error tool result that the client cannot override. Or it pauses for approval exactly like `always_ask`.

`auto` is not a human checkpoint, because a call that the server judges safe runs before anyone sees it. Sunita can use `auto` on routine tools, but any tool that a person must review needs `always_ask`.